**Q: I'd rather talk than type. Does voice dictation work in Claude Code's agent view?**

It does, in two places. Claude Code v2.1.145 added voice dictation support to the dispatch input and to the reply input in the peek panel.

The dispatch input sits at the bottom of agent view, and it's where you describe a new task to start a background session. The peek panel is where you check on a session and reply to it. Open agent view with `claude agents` on v2.1.145 or later to dictate in either one. Agent view is in research preview, so its interface and keyboard shortcuts may change.